Where does the "server is busy with big transcripts" handler belong? A developer at a weather forecasting startup wraps a dozen Compliance API calls from Anthropic's Claude Platform and is about to paste that handler into each wrapper, enabling it only for one sort direction.

Both guesses need correcting. The 429 with error code `transcript_read_server_busy` has a single origin:

```text
GET /v1/compliance/apps/sessions/local/{session_id}/messages
```

This endpoint returns the messages of a local session, meaning one that ran on a user's machine. No other Compliance API endpoint returns the error, so the remaining wrappers don't need the branch. It might appear for a page of a very large session with either `order` value, so the handler must be active in both directions. The code arrives in `error.details.error_code`; it isn't a rate limit, and the remedy is resending the unchanged request after `retry-after` seconds.